Turn one works and turn two fails in a bank's help-center bot. Just before each Claude API call, a middleware layer attaches matching help articles to the customer's question. The history table, however, saves only what the customer typed. When the history is replayed, the first message lacks its articles.

On a Claude model with preserved thinking, Claude's earlier thinking was produced after the message as it was sent, articles included. The replayed request puts something different before the same thinking. A changed earlier message can make that thinking invalid, so the request fails the prefix check and can get a 400 error.

Any context that application code adds to a message should be stored with that message. The bot saves the message after the middleware has run, and later requests resend that saved version without looking up the articles for old turns again.